`CLAUDE_CODE_DISABLE_BACKGROUND_TASKS`, set to `1` in the `env` of Claude Code managed settings, protects hooks that check command output in Claude Desktop on 3P. In version 20.24353.0 or later, if the user sends a message while a shell command runs in a Code session, a `PostToolUse` hook can run before the command ends and get no output. The variable prevents that.

```json
{
  "env": {
    "CLAUDE_CODE_DISABLE_BACKGROUND_TASKS": "1"
  }
}
```

If these are the device's first Claude Code managed settings, also include `"parentSettingsBehavior": "merge"`, or they can replace Claude Desktop's policy, including the sandbox.